Developer API keys and Admin API keys are the two kinds of API key on Claude Platform, and each has its own job. A Developer API key is the secret that code uses to call Claude. An Admin API key is for managing an organization. Check which of the two a task requires before creating a key.